**How paid subscription history shows up when using a Claude promotion**

Paying for Claude now and having paid for Claude before lead to the same result with a promotion: the user is ineligible. Coupons and promotions are generally limited to first-time users of a paid plan, and neither a current nor a former subscriber fits that description. The error text that signals this ineligibility reads "This promotion is not available for your account", and it covers both situations with identical wording.